**Q: I saved the image links from a Notion page yesterday and today they're dead. I assumed those URLs were permanent?**

Notion-hosted ones are temporary. The Notion API reference in the notion-api skill of Anthropic's claude-tag-plugins repository gives two payload forms for `image`, `video`, `audio`, `file` and `pdf` blocks. One is `{type:"external", external:{url}, caption}`. The other is `{type:"file", file:{url, expiry_time}}`, used for files Notion hosts. URLs of the `file` kind expire after about 1 hour, so re-fetch the block, for example with `GET /blocks/{id}`, when you need the link again.

Creating these blocks has its own restriction: only the `external` form is accepted.

```json
{"type": "image", "image": {"type": "external", "external": {"url": "https://example.com"}}}
```